Signing in with Claude (beta) takes a user from a login choice to a signed ID token in this order:

1. The user picks Claude, either from the developer's connector or from the login page, and signs in to Claude.
2. Claude shows an approval page with the app's name and what the app asks for.
3. The user approves, and the browser returns to the developer's server.
4. The app receives a signed ID token containing the approved details.